Changes that only affect static types are one exception in the versioning policy of the Anthropic Python SDK (the `anthropic` package). Static types are the annotations that a type checker reads without running the program. The SDK generally follows Semantic Versioning (SemVer), yet it may release a backward-incompatible change of this kind as a minor version, provided that the change does not break runtime behavior.